**How many quizzes in the human-agent teams course? Do I get anything at the end?**

One quiz, then a badge. The Claude Academy course "Building effective human-agent teams (beta)" has a single assessment, called "Course quiz" and marked "Quiz 1 of 1". Claude Academy lists it at 4 minutes. It sits at the end of the course, directly after the lesson "Some practical ways to get started". The item that follows the quiz is the completion badge, which is the final entry in the course outline. The closing sequence of this beta course is therefore the last lesson, the 4-minute course quiz, and the completion badge.